**My notes say MCP clients offer sampling, roots and elicitation, and that logging is a standard utility. Is that still right?**

Only partly. In version 2026-07-28 of the Model Context Protocol (MCP) specification, three items from your notes are deprecated. Two are client features, sampling and root directory lists, and the third is the logging utility.

Elicitation is still a current client feature, provided by clients. It is one way a server gets additional client input to complete a request. Among the utilities, which cover cross-cutting concerns, argument completion and pagination remain current.

For 2026-07-28, the corrected notes read as follows: the client feature is elicitation, with sampling and root directory lists deprecated, and the utilities include argument completion and pagination, with logging deprecated.